**List External Storage and Get External Storage (Claude API)**

List External Storage and Get External Storage are two read endpoints for External Storage, the Claude API's term for buckets registered from an organization's own cloud account.

```
GET /v1/organizations/external_storage
GET /v1/organizations/external_storage/{external_storage_id}
```

List External Storage lists the organization's External Storage, newest first. Get External Storage gets one External Storage in the organization, identified by the ID in the path. Both belong to the beta Organization endpoints.